Pulling only the text out of a mixed Claude API response, without risking an exception on a thinking block, is a job for the `Optional<T>` accessors in the Java SDK. `ContentBlock` offers `.text()` and `.thinking()`, consumed with `.stream().flatMap(...)` across a list or `.ifPresent(...)` on one block. Boolean-plus-unwrap pairs like `isThinking()` / `asThinking()` also exist, but there the unwrap throws when the variant does not match.

```java
response.content().stream()
    .flatMap(block -> block.text().stream())
    .forEach(textBlock -> System.out.println(textBlock.text()));
```